**Q: I've inherited an agent loop and suspect something in it is invalidating Claude's `thinking` blocks, but I can't tell where or how often. Any tooling?**

The `claude-api` skill has a subcommand for this problem. Edits to conversation history can invalidate `thinking` blocks in a Messages API application, and the subcommand targets those edits:

```text
/claude-api preserved-thinking-migration
```

It helps with three jobs: finding the history edits that invalidate the blocks, measuring them, and fixing them. Finding and measuring address your two open questions before you change anything. The `claude-api` skill is an open-source Agent Skill that comes with Claude Code and can be installed in other environments that support Agent Skills.